**Will a draft plugin be exposed the moment I create it?**

*A bit nervous here. I want to upload an unfinished plugin through the Claude Enterprise Plugins API, and I'd hate for the whole company to see it.*

That depends on the marketplace, the container the plugin goes into. A plugin created with `POST /v1/organizations/plugins` has no installation settings (the rules for who can use it) of its own, so it takes the marketplace's default. When nobody has set one, the result is `not_available` and members do not see the plugin until you give it a setting.

Check first, though. Look up the marketplace with `GET /v1/organizations/plugin_marketplaces/{marketplace_id}` and read `default_installation_preference`. If someone set it to `auto_install`, for example, your draft inherits that value.